**Q: How should joining, starting media and leaving be modeled in an Android app on the Zoom Video SDK?**

Model each one as a deliberate change of state. The partner-built Zoom plugin, hosted in Anthropic's knowledge-work-plugins GitHub repository, says in the Android design guidance of its Video SDK skill: "Treat join/start-media/leave as explicit state transitions." A state transition is a defined move of the app from one condition to another. The guidance names three such moves, and start-media is listed as its own item, separate from join and leave. The same guidance also says to keep Zoom Video SDK calls within a session controller or ViewModel boundary and to drive the UI from the SDK's event streams.